Interactive connectors in Claude, as expanded on November 10, 2026, open the whole connected tool next to the conversation when that tool supports it. The user can work in the tool, and can hide the chat or switch to full screen when more room is needed. With tools like Confluence or Notion, what opens is the full editor, signed into the user's own account, rather than a limited preview.